# Decision guide: `/code-review` with or without `ultra`

Claude Code's `/code-review` runs a review in your own session. Adding `ultra` sends the work to ultrareview, a deeper review in the cloud that needs claude.ai account authentication, among other requirements. The argument also changes how Claude Code reads the rest of the line.

| Your goal | What to type | How it is read |
| :- | :- | :- |
| Review a path locally | `/code-review src/auth` | All text after the effort level and flags is the target. |
| Cloud review against another base | `/code-review ultra develop` | A single word is a base branch or PR number. |
| Cloud review with a stated concern | `/code-review ultra check my auth changes` | Longer text that names no branch or PR becomes a note. |

**Do you want to attach a note?** Use `ultra`. In the third row, the current branch is reviewed and Claude relates the findings to the note. Without `ultra`, those words would be the review target. That holds even for text that starts with a command name: `/code-review /fix-issue 123` reviews with `/fix-issue 123` as target text and doesn't load `/fix-issue` as a second stacked skill.

**Should cloud findings go to the pull request?** For an `ultra` review of a `github.com` pull request, add `--post`. It preselects posting the finished findings to the PR in the launch dialog and requires Claude Code v2.1.227 or later.

**Will the review start without you typing it?** Claude can run the skill when you ask in plain language for a review of your changes, and a session-scoped scheduled task can run it with `/code-review` as its prompt. For the scheduled case, leave `ultra` off, because such a task never launches the cloud review.